Ten minutes before a demo, a startup founder's Windows note-taking bot refuses to enter the test call. She has no time to guess and wants a short list to work through in order.

The Zoom plugin's troubleshooting guide for the Zoom Meeting SDK on Windows has a six-item checklist for failed meeting joins:

1. The meeting number is correct, which means 10-11 digits.
2. The meeting password is correct, if one is required.
3. Authentication succeeded before the join was attempted.
4. The meeting is currently active, meaning the host has started it.
5. The meeting hasn't reached capacity.
6. The code uses the `SDK_UT_WITHOUT_LOGIN` user type for JWT auth, in which the app authenticates with a JWT token.

The last item corresponds to one line in the join code:

```cpp
joinParam.userType = SDK_UT_WITHOUT_LOGIN;  // REQUIRED for JWT auth
```